**Finding a Claude Code session's cache hit ratio and miss count**

There are two places to learn how often a Claude Code session has hit the prompt cache, how many misses it has had, and whether the cache is currently warm. A status line script can take those figures from the `prompt_cache` object. For a one-off look, run `/usage` and find `Prompt cache (main)` in the Session block; it is added only after the first response in the main conversation. Neither option is available in versions earlier than Claude Code v2.1.251.